The `ca.crt` key of the `mcp-tunnel` secret stores, in base64, the certificate authority (CA) certificate of a Helm install of a Claude Enterprise MCP tunnel. Extracting that key, decoding it and hashing it yields the install's CA fingerprint:

```bash
kubectl -n mcp-tunnel get secret mcp-tunnel -o jsonpath='{.data.ca\.crt}' | base64 -d |
  openssl x509 -noout -fingerprint -sha256 | cut -d= -f2 | tr -d : | tr A-F a-f
```

Use it on release 3.0.0 or later when the install doesn't run with your own server certificate. Substitute your install name for `mcp-tunnel` if you chose another.